# A conversation before a first Managed Agents project

**New engineer:** Our services run on AWS. Is Claude Managed Agents available there?

**Mentor:** Yes, in beta, on both Amazon Bedrock and Claude Platform on AWS. The Claude API and Claude Models on Google Cloud (Anthropic managed) offer it in beta too. Its beta header is `managed-agents-2026-04-01`.

**New engineer:** Which models can an agent use?

**Mentor:** Twenty, in five families. For Opus there are `claude-opus-5-6`, `claude-opus-5-5`, `claude-opus-5`, `claude-opus-4-8`, `claude-opus-4-7`, `claude-opus-4-6` and `claude-opus-4-5-20251101`. Sonnet has `claude-sonnet-5-6`, `claude-sonnet-5-5`, `claude-sonnet-5` and `claude-sonnet-4-6`. Haiku has `claude-haiku-5-5` and `claude-haiku-4-5-20251001`. Fable has `claude-fable-5-2`, `claude-fable-5-1` and `claude-fable-5`. Mythos has `claude-mythos-5-2`, `claude-mythos-5-1`, `claude-mythos-5` and `claude-mythos-preview`.

**New engineer:** What happens to the conversation when a session finishes its work?

**Mentor:** The transcript stays until you delete it, because a session is a stateful resource. Managed Agents is not eligible for zero data retention, or ZDR, apart from self-hosted Managed Agents under Legacy ZDR.

**New engineer:** Suppose a session uses a `self_hosted` environment. Does my event code change?

**Mentor:** One event becomes relevant, `user.tool_result`. In those sessions, and only in those, your integration is responsible for providing the `agent_toolset` results. The SDK helpers and the CLI do that automatically, so you write the handling yourself only when you use neither.